Picture an Amazon S3 bucket that has rejected Anthropic's writes for two hours while serving as customer-owned storage in the Enterprise Frontier Safeguards (EFS) beta. The outage is past the mark of roughly one hour, so the Anthropic account team should hear about it immediately. The owner fixes the bucket as fast as possible and sends a second notice once it's functioning. One step still remains on Anthropic's side, and it can fail: the recovery.